**Q: My team heard the Claude Message Batches API has a beta called "extended output." What would anyone actually use that for?**

Extended output is built for cases where one request must produce one very long answer. It is enabled by the `output-300k-2026-03-24` beta header, which lets a batch request on a supported model such as Claude Opus 5.5 set `max_tokens` as high as 300,000 instead of 128,000.

Good fits are long single-turn responses: a book-length draft, a body of technical documentation, an exhaustive data extraction, a large code scaffold, or a long chain of reasoning. If your task is one prompt followed by one huge response and you can wait for asynchronous processing, this is the feature to consider.